**Recommended security measures for MCP resources**

The SHOULD-level security considerations for resources in the Model Context Protocol (MCP), version 2026-07-28, consist of two measures. Access controls SHOULD be implemented for sensitive resources, and resource permissions SHOULD be checked before operations. A resource is data, identified by a URI, that a server exposes to clients as context for language models. These recommendations sit alongside the stricter MUST rules on URI validation, binary encoding and `file://` path sanitization.